A consultancy installs the same meeting-minutes agent for three clients, each of which buys model access differently. The developer pasted one "applicable terms" paragraph into all three handover notes.

With self-hosted Claude Managed Agents, terms and retention for model calls depend on the inference provider, so each note needs its own paragraph:

* **Amazon Bedrock or Claude Models on Google Cloud (Google managed):** the client's agreement with that cloud provider applies, including its data retention terms.
* **Microsoft Foundry:** Anthropic's data use terms apply under both hosting options, and Microsoft's terms also apply to the use of Foundry.
* **A model gateway:** the terms are those of the provider that the gateway sends calls to, so the developer asks where it forwards them.

All three notes share one caveat. Some models have their own data retention requirement, and it applies wherever they're offered.